Twenty members per page is the page size that a Claude Enterprise organization gets when it lists an RBAC Group's members through the Claude API without choosing a size. A page can be made as small as 1 item or as large as 1000 items. On the beta List RBAC Group Members endpoint, the optional query parameter that controls this number is `limit`. Requesting the largest page looks like this:

```
GET /v1/organizations/rbac_groups/{rbac_group_id}/members?limit=1000
```